**Q: What sorts of categories are worth adding to the Claude Code Security Reviewer's scan?**

The documentation for the Claude Code Security Reviewer Action (`anthropics/claude-code-security-review`) suggests three kinds of custom category for the file referenced by `custom-security-scan-instructions`. Technology-specific categories add checks for your particular tech stack, and the documented example is "GraphQL Security". Compliance-focused categories add regulatory requirements, illustrated by "GDPR Compliance". Business-logic categories add domain-specific vulnerabilities, with "Payment Processing" as the example. All three kinds extend the default scan, whose categories are still checked.